nCino Mortgage LO MCP, a Claude marketplace plugin through which loan officers manage their nCino mortgage pipeline, lists five tools that concern borrowers. Four of them follow a create, get, list and update pattern: `ncino_mortgage_create_loan_borrower`, `ncino_mortgage_get_loan_borrower`, `ncino_mortgage_list_loan_borrowers` and `ncino_mortgage_update_loan_borrower`. The fifth, `ncino_mortgage_send_borrower_welcome_email`, is named for sending a welcome email to a borrower.